# Worked example: writing pixels into a WPF WriteableBitmap

For WPF apps on the Zoom Video SDK for Windows, the Zoom plugin's UI Integration Guide (in Anthropic's knowledge-work-plugins repository) offers direct writes to a `WriteableBitmap` as a higher-performance alternative to converting frames through a PNG stream. Its example method, `CreateErrorBitmapSource`, builds a solid red image:

```csharp
private BitmapSource CreateErrorBitmapSource(int width, int height, string message) {
    var writeableBitmap = new WriteableBitmap(width, height, 96, 96, PixelFormats.Bgr24, null);
    writeableBitmap.Lock();

    unsafe {
        byte* backBuffer = (byte*)writeableBitmap.BackBuffer;
        int stride = writeableBitmap.BackBufferStride;

        for (int y = 0; y < height; y++) {
            for (int x = 0; x < width; x++) {
                byte* pixel = backBuffer + y * stride + x * 3;
                pixel[0] = 0;    // Blue
                pixel[1] = 0;    // Green
                pixel[2] = 255;  // Red
            }
        }
    }

    writeableBitmap.AddDirtyRect(new Int32Rect(0, 0, width, height));
    writeableBitmap.Unlock();
    writeableBitmap.Freeze();  // Thread-safe

    return writeableBitmap;
}
```

After creating the bitmap, the method calls `Lock()` and then enters an `unsafe` block, where `BackBuffer` supplies the starting pointer and `BackBufferStride` supplies the stride that multiplies the row number.

With `PixelFormats.Bgr24`, a pixel occupies 3 bytes, ordered blue, green, red. Take the pixel at x = 10, y = 2. Its address is `backBuffer + 2 * stride + 30`. The first byte there is blue and gets 0, the second is green and gets 0, and the third is red and gets 255. Repeating this for every x and y fills the image with red.

Three calls finish the job in order. `AddDirtyRect` receives a rectangle covering the full width and height, `Unlock()` follows, and `Freeze()` comes last. Freezing makes the bitmap thread-safe so that it can cross threads in WPF, and the guide's PNG path freezes its `BitmapImage` for the same reason.